**Q: My Claude Cowork session runs in the cloud now, so I can quit the desktop app and Claude will keep clicking through websites for me, right?**

Not for the browsing part. Cowork in the cloud runs Claude's work on Anthropic's servers, but browser use is one of the capabilities that reaches things on your own computer. Whenever Claude drives a browser as part of a task, the Claude Desktop app has to be open on that machine, and running the session in the cloud doesn't lift that requirement.

Local file access, local connectors and computer use depend on the desktop app in the same way. If your task involves navigating sites, leave Claude Desktop open. Cowork is available on paid plans: Pro, Max, Ultra, Team and Enterprise.